**Decision guide: does your Claude Code plugin need a `plugin.json`?**

The manifest of a Claude Code plugin, `plugin.json`, is optional. These questions settle whether to write one.

**Does the plugin have to ask the user for a value?** If so, write a manifest. Values that Claude Code prompts for are declared under `userConfig`. A deployment plugin that needs a token would include:

```json
"userConfig": {
  "api_token": {
    "type": "string",
    "title": "API token",
    "description": "Token for the deployment API",
    "sensitive": true
  }
}
```

**Do you want to define a component inline?** An inline definition lives in the manifest, so one is needed. The `commands` key accepts an object that maps command names to definitions. A definition with `content` holds the command's text directly, and a definition with `source` refers to a file:

```json
"commands": {
  "about": {
    "content": "Explain what the deploy-tools plugin provides.",
    "description": "Describe this plugin"
  },
  "status": {
    "source": "./commands/status.md",
    "description": "Show the current deployment status"
  }
}
```

**Is any component stored outside its default directory?** The manifest is where such a component gets declared, so write one.

**Do you want metadata?** Metadata such as `version`, `description`, and `author` is carried by the manifest.

**Was every answer no?** Then the manifest can be skipped. Claude Code loads whichever components it finds in the standard layout, the set of default component locations. With no manifest to supply a name, the plugin is named by its marketplace entry, or by its directory when you load it with `--plugin-dir`.